Lucia is designing a database table for the Microsoft Purview sensitivity labels that the Compliance API reports, and needs to decide which columns may be empty. The labels appear in the `labels` array of `purview_sensitivity_labels` on `claude_file_text_extracted` activities from `GET /v1/compliance/activities`.

`label_id`, the label's ID in Microsoft Purview, is a lowercase GUID and is always present. The others need nullable columns. `entra_tenant_id` is the lowercase GUID of the Microsoft Entra tenant the label belongs to, null or absent when the file does not name exactly one tenant or names something that isn't a GUID. `has_protection` is whether the file says the label encrypts it, null or absent when the file does not say. `set_at` is when the file says the label was applied, in UTC and whole seconds, null or absent without a readable time.